Revoking and replacing `ANTHROPIC_ENVIRONMENT_KEY` is the response to a suspected leak in a self-hosted Claude Managed Agents (beta) environment. This service key authorizes polling the environment's work queue and submitting results to sessions. Revoke it and generate a replacement immediately, on suspicion alone, since Anthropic cannot know that the key was compromised. Every request is validated against revocation, which makes the change effective on the worker's next call. Keep the new key in a secrets manager.